**Rows and columns that keep their meaning**

A catering coordinator, Bram, receives price lists from wholesalers as PDFs. When he copies a table out of one, the figures collapse into a single run of numbers, and he can no longer tell which price belongs to which product or order size.

His company's developer can skip the copying and send the PDF to Claude through the Claude API. When Claude processes a PDF, it can understand tables and the relationships among the data in them, so a question that depends on matching a row to a column can be asked of the original file. In Python, the base64-encoded PDF goes in a content block of type `"document"`, and the question follows in a text block.

```python
[
    {
        "type": "document",
        "source": {
            "type": "base64",
            "media_type": "application/pdf",
            "data": file_bytes,  # base64 string of the price list
        },
    },
    {"type": "text", "text": "What does olive oil cost at each order size?"},
]
```